**`client.beta.skills.delete()` from August 27, 2026**

`client.beta.skills.delete()` removes a Skill and all of its versions together in the Claude SDK versions released on August 27, 2026: Python 1.2.0, TypeScript 0.122.0, Go 1.68.0, Java 2.59.0, Ruby 1.67.0, and C# 12.44.0. Those releases brought a second Skills change, a rename. The beta Messages type for the container Skill reference, previously `BetaSkill`, became `BetaContainerSkill`.